# Handoff memo: what the Azure administrator sends the Claude Console administrator

When different people manage Microsoft Entra ID and the Anthropic organization, Workload Identity Federation for an Azure managed identity depends on a few values crossing between them.

**What gets built.** The Console administrator needs a federation issuer (the Entra tenant's record), a service account and a federation rule (the claim match). Opening `platform.claude.com/keys/workload-identity`, clicking **Connect workload** and picking the **Microsoft Entra** tile walks through all three. The same values work when sent to the Admin API instead.

**What to send, and where it lands.**

| Value from Azure | Destination |
| --- | --- |
| Tenant ID | `issuer_url` and the rule's `tid` claim |
| Managed identity's object ID | The rule's `oid` claim |
| `aud` from a decoded token | The rule's `audience` |
| Token version | The **Token issuer** selector |

**Token version.** For v2.0 tokens, select **v2.0 (login.microsoftonline.com)**; the issuer URL is `https://login.microsoftonline.com/<TENANT_ID>/v2.0`. The selector opens on v1, which suits tenants with existing registrations that emit v1.0 tokens, so it has to be changed deliberately.

**Number of tenants.** State how many are in scope. The URL contains the tenant ID, so every tenant gets a separate issuer record. Each one sets `"jwks": { "type": "discovery" }`, since Entra serves an OpenID Connect (OIDC) discovery document there.

**Resulting match block**, where `<APP_ID>` is the audience app registration's client ID:

```json
{"audience": "<APP_ID>", "claims": {"oid": "<object ID>", "tid": "<TENANT_ID>"}}
```

Pinning `oid` limits the identities that can exchange a token.

**One follow-up.** After the wizard, raise the issuer's `max_jwt_lifetime_seconds` to `86400`, which managed identity tokens require. A leaked Entra token then stays exchangeable for longer.